**Q: Is there wording that gets Claude Fable 5 to stop planning and commit when a task is open-ended? I don't want to limit its reasoning, only its replies.**

Claude Fable 5 can overplan on ambiguous tasks, and this prompt is the recommended fix:

```text
When you have enough information to act, act. Do not re-derive facts already established in the conversation, re-litigate a decision the user has already made, or narrate options you will not pursue in user-facing messages. If you are weighing a choice, give a recommendation, not an exhaustive survey. This does not apply to thinking blocks.
```

The last sentence addresses your concern. It exempts thinking blocks, so the instruction is aimed at what the user sees: no rehashed facts, no reopened decisions, no narration of discarded options, and a recommendation in place of a full survey.